**Where Claude Enterprise plugins are kept**

Plugins in a Claude Enterprise organization sit inside containers, and each container belongs to someone. Some belong to the organization itself, while others are personal to an individual member. Besides its owner, every container has a source, indicating whether its plugins are uploaded or synchronized from Git. The Plugins API calls this container a marketplace, and a plugin object points to the one holding it through the `marketplace_id` field.